**Our rotation job replaces vendor keys on a schedule. Is there a programmatic way to keep the keys that Claude uses in Slack current?**

Yes, through the Claude Tag API. A Claude Tag Bundle can hold credentials for outside services, a billing API for example, and those credentials let Claude work with the services from Slack. The API opens that store to your organization's own systems: they can add a credential to a Bundle and rotate its secret later, so your job can send each new key itself.

Check eligibility first. The Claude Tag API is in beta, under the beta header `experimental-claude-tag-2026-10-21`, and only Claude Enterprise organizations can use it.